After adding a folder name to `~/.claude/statusline.sh`, Lena saved the file and stared at the bottom of her Claude Code window. The bar looked exactly as before, and she wondered whether she had to restart the whole session to see her change.

A restart is unnecessary. The bar is the Claude Code status line, which displays the output of the script named in the `statusLine` setting. Saving that script file is not itself an update trigger, so an edit shows up the next time a trigger re-runs the script. A new assistant message arriving, `/compact` finishing, a permission mode change or a Vim mode toggle will each do it.

Editing the settings behaves differently: changing the `command` value under `statusLine` makes Claude Code run the new command right away. For a script edit, Lena can send a prompt and check the bar once the reply arrives.